To allow a Claude Managed Agents agent to write programs that coordinate many agents, or to take that ability away, change the agent's configuration. The beta feature involved is dynamic workflows, and its control lives in the block named `multiagent`, under the setting named `workflows`. A developer working in C# or Go looks for `Multiagent` and then `Workflows`, since those two SDKs spell the names with a capital first letter.